`BetaManagedAgentsAgentEvaluatedPermission.ASK` marks a Claude Managed Agents tool call that has paused for the client's decision. The class lives in the Anthropic Java SDK package `com.anthropic.models.beta.sessions.events`. To test for it, wrap the constant in `Optional.of(...)` and compare it with the tool-use event's `evaluatedPermission()` through `.equals(...)`. A match means the call awaits a tool confirmation event.

```java
import com.anthropic.models.beta.sessions.events.BetaManagedAgentsAgentEvaluatedPermission;
import java.util.Optional;

var ask = Optional.of(BetaManagedAgentsAgentEvaluatedPermission.ASK);
var call = event.asAgentToolUse();
boolean paused = call.evaluatedPermission().equals(ask);
```